**External context or a reusable recipe in Excel, PowerPoint, Word, and Outlook**

Someone using Claude inside Excel, PowerPoint, Word, or Outlook may want one of two things that the add-in can be extended with. If the need is information from outside the open file or email, the feature is Connectors. If the need is a recipe for a task that can be reused, the feature is Skills. All four add-ins, known together as Claude for M365, support both extensions, although what is available differs between direct Claude account sign-in and third-party platform connections.